**Q: I know a string is in my project, but when Claude Code runs `grep` in the shell it finds nothing. It's the same grep I use in my terminal, isn't it?**

Probably not. On macOS, Linux, and WSL, the `grep` that Claude runs through Claude Code's Bash tool is by default an embedded `ugrep`. In a recursive search it leaves out binary files and gitignored files, so it may have skipped the file holding your string.

Ask Claude to search this way instead:

```
command grep -ra
```

That form runs the system `grep` rather than the embedded one, and it searches the binary and gitignored files that were left out.